**Saving a continuation token for later**

Lucía's team processes insurance claim summaries in a job queue. When a reply stops early, they save the continuation value in a short fixed-width database column and retry whenever a worker is free, sometimes days later.

Both habits conflict with how the beta Claude Messages API (POST `/v1/messages`) treats this value. A `stop_details.resumption` of `type: "available"` carries an opaque `token` that continues the stopped turn. It must be stored and sent back unchanged, within 24 hours. It can be far larger than the rest of the response, and its size and encoding can change, so the column should not truncate it or assume a format.

To continue, the worker resends the request with the response's content at the end of `messages` in an `assistant` message, and sets:

```json
"resumption": {"type": "enabled", "token": "..."}
```